`resumption` is a top-level request field of Resumable Messages (beta), and on Claude Models on Google Cloud (Google managed) its placement is constrained when prompt caching is in use. In every request body of the turn, it goes after `messages`. The same holds for any other top-level field whose value changes during the turn, for example `service_tier` or `stream` if those are altered on a resuming request. The Python, Go, Java, and PHP SDKs follow a different rule: leave `max_tokens` unchanged for the entire turn rather than arranging the fields.